Recurring posts from Claude, such as meeting prep notes that arrive each morning, don't have to be requested again every day. One message in a direct message with Claude Tag, stating the timing and the contents wanted, is enough, and Claude keeps posting on that schedule until the user alters or ends the arrangement. Claude Tag calls this kind of standing instruction a routine.